**Order of steps inside `refresh_connection()`**

`refresh_connection()` in Anthropic's Python Linked billing sample (Claude Platform OAuth, beta) does all its work under a lock for one connection, the record tying a customer's Claude organization to your user profile. It loads the tokens, raises if `on_hold` is set, returns early when more than 600 seconds remain and `force` is False, builds the request, saves a held copy, POSTs, and saves the new tokens. Because `on_hold` is tested first, `force=True` can't override it, and a still-valid access token isn't returned either.

```python
with connection_locks[connection_id]:
    tokens = load_tokens(connection_id)
    if tokens.on_hold:
        raise hold_error(connection_id, f"Reason: {tokens.hold_reason}.")
    if not force and tokens.expires_at - time.time() > REFRESH_MARGIN_SECONDS:
        return tokens.access_token, tokens.expires_at
```